"Which crates do I need?" asks a developer who is adding Claude to a Rust command-line tool for cataloging vinyl records. She wants each seller's description returned as her own `Record` struct, and so far she has added only the `anthropic` crate.

What she is after is structured outputs, where Claude's response is JSON that follows a schema. The Claude Rust SDK builds that schema from a Rust type, and the setup takes three crates and two feature flags:

```bash
cargo add anthropic schemars serde --features anthropic/schemars,serde/derive
```

The flag `anthropic/schemars` switches on the `schemars` feature of the `anthropic` crate, and `serde/derive` switches on the `derive` feature of `serde`. With those installed, her struct derives `JsonSchema` from `schemars` and `Deserialize` from `serde`:

```rust
use schemars::JsonSchema;
use serde::Deserialize;

#[derive(Debug, Deserialize, JsonSchema)]
struct Record {
    artist: String,
    title: String,
    sealed: bool,
}
```

She then names it in `client.messages().parse::<Record>(params).await?`.